A video-captioning company set up an S3 bucket for Anthropic some time ago. Its engineer downloads the newer setup file from the Claude Console and is about to drop it over the old one in the same Terraform directory.

The Enterprise Frontier Safeguards (EFS) bucket Terraform file must not be applied where an older file was applied. Current role names carry 20 characters derived from the organization id, user profile ID and bucket name. If the names in the Terraform outputs lack them, as `anthropic-efs-ingest` does, the apply would delete those roles and cut off Anthropic's access to that bucket. The engineer should leave such roles untouched and contact Anthropic.

Hand edits after an apply are ruled out as well. The bucket configuration, bucket policy, key policy, roles and role policies all stay as created, with setting `review_expiry_days` (review file lifetime) as the sole exception.